No production logs exist yet for a chess-coaching app built on Claude Sonnet 5.5, so its developer needs a small experiment to see whether a rewritten chat history gets rejected. A probe of the preserved-thinking check, which matches replayed `thinking` blocks to the conversation before them, goes like this.

Send Claude Sonnet 5.5 a history it produced itself, edited so that a thinking block comes after the edit. Include the `thinking-binding-controls-2026-08-01` beta header and leave out `prefix_mismatch_behavior`. Send the unedited history too, as a control. Then read the result:

- A 400 that the unedited request doesn't get means the request got the error.
- `thinking_mismatch_allowed` entries mean it got no error.
- An empty array proves nothing.

The Message Batches API returns 200 either way, so its status code reveals nothing here. On this model, with the field unset, one result also says nothing about later requests.